**Can my verdict depend on Claude's thinking or on the tool schemas?**

Neither reaches you. The transcript that Inference hooks send a Claude Enterprise organization's AI security server covers the conversation up to the current model call: message text, prior turns, tool calls with their results, and extracted attachment text. It never includes Claude's hidden reasoning, tool definitions, system prompts, or raw file bytes. A file's bytes can appear only in a file frame, the request sent for file checks when **Check files** is on. One more case to know: when Claude gets only an attachment's file path, the transcript holds just the text that tools return from that file.